Claude in Claude.ai can verify the statistics in a published paper. Given the manuscript and the raw data files behind it, Claude parses the text, extracts every statistical claim and reruns each analysis on the data the user provided. Comparing the reported results with the recalculated ones shows whether the study's conclusions are supported by its data. The exercise also teaches the reader what to watch for when assessing research methods.